An integration developer, Hana, updated her company's AI application, and one partner's server now refuses its requests while the others answer normally. She suspects the two sides speak different editions of the protocol and considers hard-coding a table of which partner accepts what.

The Model Context Protocol (MCP), version `2026-07-28`, handles version selection itself. On each request, the `_meta` field `io.modelcontextprotocol/protocolVersion` declares the version the client is speaking. A server that does not support that version rejects the request with an `UnsupportedProtocolVersionError`, which lists the versions it does support. The client then retries with a mutually supported version.

Hana can also learn the versions up front. The `server/discover` response includes `supportedVersions`, for example `["2026-07-28"]`, listing the versions the server accepts. That call is optional for clients, so she may either discover first or send requests directly and handle the error.